**Running two SSO setups under one Claude parent organization**

A company may need Okta and Microsoft Entra connected to Claude at the same time, each handling its own single sign-on and directory sync. It may also want a single email domain to sign in through both. The first need is met by the multiple identity providers feature, and the second by split domains. Both are in beta and are offered on Enterprise plans and Claude Platform, for parent organizations that have enrolled in centralized management.